# Helpdesk Entry: Connecting Claude Code to Claude Enterprise

**Symptom: a Windows user is trying the `curl` installer in PowerShell.**
The command `curl -fsSL https://claude.ai/install.sh | bash` is meant for macOS, Linux and WSL. A user working in Windows PowerShell installs Claude Code with this line instead:

```powershell
irm https://claude.ai/install.ps1 | iex
```

**Symptom: the installation finished and the user does not know how to begin.**
Tell them to type `claude` in the terminal.

**Symptom: the user is unsure which login method to select.**
The correct choice for a Claude Enterprise seat is "Claude account with subscription". The user then authenticates via Enterprise SSO (single sign-on) with corporate credentials.

**Symptom: the user asks the helpdesk to link their seat to Claude Code.**
Linking happens automatically when authentication succeeds. If the user still lacks access, check the seat type under Organization settings > Members. Premium seats (legacy seat-based plans) and Chat + Code or Claude Enterprise seats (usage-based plans) include Claude Code, while Standard and Chat seats do not. Admins and above can change a member's seat type.

**Symptom: the question goes beyond installation and login.**
Send the user to the Anthropic resource that matches it:

- The Docs Site supports Claude Code and API use.
- The Help Center holds documentation and FAQs on Claude Enterprise.
- Claude Academy offers interactive courses on Claude fundamentals, prompt engineering and advanced features.
- The Use Case Library collects curated examples of Claude applications across business functions.